**Q: Transaction-level exports in TRES Finance: which ones, and what's in each?**

The `tres-report-advisor` skill, part of the TRES Finance plugin for Claude Code, lists four reports for transaction-level data, each with an API type used to generate it programmatically:

- Transaction Ledger (`BASIC_RAW_TRANSACTIONS`) is the basic list with sender, receiver, amount and chain.
- Realized Gains & Losses (`EXTENDED_RAW_TRANSACTIONS`) adds cost basis and realized gains to the transactions.
- Cost Breakdown (`COST_BREAKDOWN_RAW_TRANSACTIONS`) gives transactions with a per-lot breakdown of COGS, the cost of goods sold.
- Rollup Breakdown (`ROLLUP_BREAKDOWN`) shows the individual transactions behind a rollup entry, meaning an aggregated entry.

Someone who only wants to see who sent what on which chain needs the Transaction Ledger.